**Project diary: one week building a product-description writer in the Claude Developer Console**

This invented diary is set in late September 2024 and uses Developer Console features that Anthropic had released by then.

**Monday.** I needed a prompt that turns a list of furniture specifications into catalog copy, and my own draft was weak. I opened the prompt generator, which the Console gained on May 10, 2024. Its job is to help guide Claude toward a high-quality prompt tailored to one task, so I used it to produce a second candidate.

**Tuesday.** Writing sample inputs by hand was slow. Since July 9, 2024, the Console could generate test cases for a prompt automatically using Claude, and I switched to that.

**Wednesday.** Two prompts remained in the running. Output comparison mode, from the same July 9 release, put their outputs side by side, and I picked one.

**Thursday.** With the service calling the Claude API under its own key, I wanted to know what it consumed. The Usage and Cost tabs, added June 27, 2024, broke usage and billing down by API key, token count, and dollar amount, which isolated this service's share.

**Friday.** Two more developers were joining, and my manager asked for a ceiling on the project. Workspaces had reached the Console on September 10, 2024. They supported custom spend or rate limits, so I set a spend limit, then used the user roles that came with Workspaces to control the newcomers' access.